**What do I send when a Managed Agents custom tool call needs approval?**

*My Claude Managed Agents session emitted `agent.custom_tool_use` with `evaluated_permission: "ask"`. If my user says yes, is sending "allow" enough? I'm on the TypeScript SDK.*

An approved call takes two events. First get the decision and send it as `user.tool_confirmation`. Then, only if it was approved, run the tool and send a separate `user.custom_tool_result`. You write `approvedByUser` and `callTool` yourself.

```typescript
const approved = await approvedByUser(event.name, event.input);
await client.beta.sessions.events.send(session.id, {
  events: [{ type: "user.tool_confirmation", tool_use_id: event.id, result: approved ? "allow" : "deny" }],
});
if (approved) {
  await client.beta.sessions.events.send(session.id, {
    events: [
      {
        type: "user.custom_tool_result",
        custom_tool_use_id: event.id,
        content: [{ type: "text", text: await callTool(event.name, event.input) }],
      },
    ],
  });
}
```

After a refusal, the `deny` confirmation is all your client sends.